**Q: My plan is to save the Probe SDK's final report before I call cleanup, since I'd rather not lose it. Is that what's recommended, and is there anything else about state I should watch?**

Yes, that matches the advice. The Probe SDK preflight runbook in the partner-built Zoom plugin (Anthropic's knowledge-work-plugins repository) says to persist a snapshot of the final report before cleanup, which in its lifecycle order is the `cleanup()` call on exit.

It gives two more points on event and state handling for the Zoom Probe SDK. Keep the stream lifecycle explicit by using `releaseMediaStream`. Also keep the stats callback lightweight, so that it doesn't block the UI thread.